`claude_project_tags_updated`, read from the Activity Feed of Anthropic's Compliance API, lets a Claude Enterprise organization track tag changes on claude.ai projects. It is needed because a project's `updated_at` might stay the same after a tag change. The activity lists the IDs of the tag keys that changed. It never contains a tag key's text or a tag value.